**Turning written content into video for sound-off feeds**

For sound-off feeds such as Instagram and LinkedIn, a newsletter, article, or blog post can be reworked as a short video that carries its message in on-screen text. The text presents the piece's key points, with music and stock b-roll, meaning supplementary footage, behind it. In the Descript plugin for Claude, the component that does this is named `article-to-video`.